People coming from Claude Code's interactive mode in the terminal may press Shift+Tab to cycle permission modes, but that does not work in the Code tab of Claude Desktop. Changing the permission mode from the keyboard there means opening its menu with Cmd+Shift+M and pressing a digit from 1 to 9 to choose an item. The same pattern covers the model (Cmd+Shift+I) and effort (Cmd+Shift+E) menus. Those are macOS keys; swap Cmd for Ctrl on Windows or Linux.